**`onNotificationServiceStatus` reported as abstract**

`IAuthServiceEvent::onNotificationServiceStatus` is the method that the Zoom plugin's Windows Meeting SDK guide (`anthropics/knowledge-work-plugins`) uses in its example of error C2259. When the compiler names it as abstract, the fix is to declare it with `override` in the .h file and define it in the .cpp file, both inside `#if defined(WIN32)` blocks. An empty body is fine if the callback is not needed.

```cpp
// In .h file
#if defined(WIN32)
void onNotificationServiceStatus(SDKNotificationServiceStatus status, SDKNotificationServiceError error) override;
#endif

// In .cpp file
#if defined(WIN32)
void AuthServiceEventListener::onNotificationServiceStatus(SDKNotificationServiceStatus status, SDKNotificationServiceError error) {
    // Empty implementation is fine if you don't need this
}
#endif
```